**`new Client(...)` in PHP and `Anthropic::Client.new` in Ruby with two credentials**

`new Client(...)` in the Anthropic PHP SDK accepts one of `apiKey`, `authToken`, or `credentials`. `Anthropic::Client.new` in the Ruby SDK accepts one of `api_key:`, `auth_token:`, `credentials:`, or `config:`, and Ruby's platform clients keep their own rules. In the releases for Claude API version `2026-10-21`, the calls below fail. Earlier PHP versions sent both values in separate headers, and earlier Ruby versions sent the key and ignored the token.

```php
$client = new Client(apiKey: $key, authToken: $token); // \InvalidArgumentException
```

```ruby
Anthropic::Client.new(api_key: api_key, auth_token: auth_token) # ArgumentError
```